**One convention follows you, another doesn't**

An analyst named Wen works in #analytics. Claude already follows the company's date format there, which was taught in #data-eng, yet it knows nothing about who owns the ingestion jobs, which was also discussed in #data-eng.

Claude Tag, which works in Slack, keeps two kinds of notes in a workspace. Channel notes hold what applies to one channel, such as its conventions, who owns what, and decisions made there, and Claude reads them while working in that channel. Workspace notes hold what applies across the workspace, such as organization-wide conventions. Claude can add to workspace notes from any public channel, and it reads them in every channel in the workspace, private channels included.

The date format was saved as a workspace note, so it is available in #analytics. The job ownership was kept as a #data-eng channel note, so it stays there.